A developer of a customer-support bot saves the bot's notes in a folder on the same server as the app's configuration. His code checks the file location on reads, but the routines that move and remove files accept whatever location they are handed.

He is implementing the memory tool on Claude Platform, where Claude asks for file operations under `/memories` and his handler executes them. The partial check leaves an opening for directory traversal, an attack in which a crafted path climbs out of the intended folder. A malicious path such as `/memories/../../secrets.env` can reach files outside the `/memories` directory. The handler must validate every path in every command. That covers `path` in `view`, `create`, `str_replace`, `insert` and `delete`, and both `old_path` and `new_path` in `rename`. One shared validation function, called before any file is touched, closes the gap.